On the primary thread in Claude Managed Agents (beta) with async tools, a stop caused by an `exhausted` error from a model request lets new calls run, and a message sent afterward leaves scripts open. An `exhausted` error is a `session.error` event with `retry_status` of type `exhausted`. Two documented error causes are stops on that thread because they fit this description, so they are not script-ending errors there. They are the two causes that the errors page gives for `model_request_failed_error`.